**How often does the new policy say no?**

A board-game publisher is sending a fraction of staff traffic through a new prompt-checking server. The developer has been tallying refusals by hand in a spreadsheet to judge whether the rules are too strict.

Claude Enterprise organizations can read this figure in the endpoint health area of the Inference hooks settings page in claude.ai. Inference hooks pass prompts and tool calls to your AI security server for an allow or deny verdict. **Block rate** shows denials as a share of those verdicts. It is displayed while the rollout percentage is below 100, so a partial rollout like this one is the time to use it.

The same area has **Endpoint status**, which takes one of four values: Healthy, Tripped, Not enforcing, or Not configured. You see Not configured before any endpoint has been saved.